**Hours of 429s from the Claude API, and none of them says how long to wait. Backoff isn't helping. What's going on?**

That pattern fits your usage tier's monthly spend cap. When an organization reaches that cap, the Claude API answers with HTTP 429 `rate_limit_error`, the same status and type as an ordinary rate limit. The spend-cap version arrives without a `retry-after` header, the header that tells a client how long to wait, and requests keep failing until access resumes.

Since backoff can't clear it, have your handler read the response's error code. That code is how a program distinguishes the spend cap from a rate limit, and it lets you stop retrying and alert someone instead.